The lost-or-stolen-device workflow for Claude Enterprise has a fixed order:

1. Sign the person out of your identity provider, or disable their account there.
2. Look up the member by email.
3. Call the beta Admin API endpoint `POST /v1/organizations/users/{user_id}/sign_out`.
4. Check for sign-ins after the request.
5. Confirm the sign-out where it is recorded, and review what the request doesn't end.

Step 1 leads because the device's identity provider session or the person's mailbox would otherwise let whoever holds the device sign in to Claude again.